**What an `agent.thinking` event contains**

`agent.thinking` is a progress signal in the event stream of a Claude Managed Agents session. Its arrival tells a client that extended thinking, which sessions have on by default, is under way. The event does not include the thinking itself. A handler for `agent.thinking` can record that thinking occurred or update a status indicator, but it has no thinking text available to display, log or store.